**Controlling which issue labels and assignees are accepted**

Only the label `claude` matches by default when Claude Code Action v1.0 handles `labeled` and `assigned` issue events with `track_progress` and a `prompt`. Two adjustments are possible. A different label can be named as the one to match. Alternatively, an author who filters labels in the workflow's `if:` can supply an empty string, and any label is then accepted provided a `prompt` is set. Assignees are checked only if `assignee_trigger` is set, in which case they must match it. Both label adjustments go through `label_trigger`.

```yaml
track_progress: true
label_trigger: ""
```